**Timeline: Niklas Gustavsson's path from genome data to coding without an IDE**

Niklas Gustavsson, Chief Architect and VP of Engineering at Spotify, gave this account to Boris Cherny of Anthropic in an Office Hours interview. Relative dates count back from that conversation.

**PhD years.** Gustavsson trained as a molecular biologist. Genome sequencing produced what was then considered big data, so he decided to get better at programming. A planned sabbatical year turned into close to 30 years in the industry, mostly in backend distributed systems.

**2011.** He joined Spotify.

**5 or 6 years before the interview.** Spotify identified that its code base was growing about seven times faster than the number of engineers supporting it. The company started automating maintenance, including migrations to the latest Java version, library updates and moves from one API to another.

**The "early GPT days."** Before Claude, Spotify tried using large language models (LLMs) to automate code changes. Gustavsson called the start "a real struggle." Once the team worked out how to use LLMs and judges together, the results were inspiring. They did not solve all of Spotify's problems, but they indicated the direction of travel.

**Around September of the year before.** By Gustavsson's recollection, Cherny predicted that nobody would be using an IDE (integrated development environment) by the end of the year. Gustavsson kept quiet but thought the idea crazy, and could imagine it on perhaps a two-year timeframe.

**November/December.** Opus 4.5 was probably the real breakthrough for his personal coding, he said. It went from smart autocomplete to something he could throw real problems at, with little prompt engineering. Two months after the prediction he found he no longer used an IDE, a change unlike any he had seen in 30 years of the work.